Tomás runs a small architecture practice. Wanting help with a proposal for a library renovation, he is about to hand Claude his whole Documents folder, which also holds tax records, old bids and holiday photos.

In Claude Cowork, the folder that a user adds in the Claude desktop app is where Claude reads and saves work, and it should be scoped to one project or stream of work. Claude doesn't need the entire documents folder, only the one containing the files that the task requires.

The contents matter too. Cowork works best when the folder carries the context for the job: source materials, relevant documents and templates. Tomás should add his library renovation folder and check that it holds the client's brief, his site notes and the firm's proposal template.